**Question:** I keep seeing "fine-tuning" listed as an advanced option for legal summaries with Claude. What does it actually get a firm that works in one narrow area, like commercial subleases?

**Answer:** It gets you a model adapted to that area. Fine-tuning retrains Claude on a custom dataset you curate to match your legal summarization needs, and that retraining adjusts the model's weights and parameters. The purpose is for Claude to fit the specific requirements of your legal domain and to summarize documents according to your standards. It counts as an advanced strategy, one to consider in complex scenarios when you want to go beyond standard prompt engineering. One limit applies: Claude fine-tuning is currently offered only through Amazon Bedrock.